A test agent's Keycloak user lets an administrator check a realm that accepts workload authorization grants from a self-hosted Claude Managed Agents deployment. It is created like any other agent's user: add a user with no group, assign roles on the **Role mapping** tab, and link it on the **Identity provider links** tab. The difference is that it receives the role of every scope. As a result, anyone able to start that agent's sessions holds every scope, so the user must be deleted after any testing.